The first scheduled sales digest arrives on Monday, and Liam, the regional sales director, finds it too long. It also buries the stalled deals at the bottom. He considers writing the whole request again from scratch.

A reply is enough. In Claude Tag the digest is a routine, which is recurring work that Claude runs on a schedule, and its first post is best treated as a draft. Liam replies in that post's thread with what he wants different:

```
Put stalled deals first and keep the digest to five bullets.
```

Claude reads the feedback, learns from it, and applies it to every run that follows. A little shaping at this early stage keeps the routine useful and worth reading, so it does not become one more message that the channel scrolls past.